**For follow-up questions I save only Claude's answer text. Does it still have its earlier reasoning?**

To keep that reasoning on the Claude Messages API, append the entire response content to `messages`, including the thinking blocks that carry Claude's pre-answer work. Then add the next user message and call the API again. In Python with Claude Opus 5.6:

```python
client = anthropic.Anthropic()

messages = [{"role": "user", "content": "Should a 25% discount or a $15 coupon come first on a $120 jacket?"}]

first = client.messages.create(
    model="claude-opus-5-6",
    max_tokens=16000,
    thinking={"type": "adaptive"},
    messages=messages,
)

messages.append({"role": "assistant", "content": first.content})
messages.append({"role": "user", "content": "What if the coupon is $30?"})

second = client.messages.create(
    model="claude-opus-5-6",
    max_tokens=16000,
    thinking={"type": "adaptive"},
    messages=messages,
)
```

The line that matters passes `first.content` whole as the assistant turn, with no filtering down to text blocks.